The nda-review skill, part of the commercial-legal plugin in Anthropic's claude-for-legal GitHub repository, tells Claude to place each inbound NDA (non-disclosure agreement) in one of three buckets. GREEN means route to signature, YELLOW means the NDA needs a lawyer's eyes on specific items, and RED means stop and talk to legal first. Those three definitions are stable. The criteria that decide which bucket a given NDA lands in are not built into the skill; they come from the team's playbook in `~/.claude/plugins/config/claude-for-legal/commercial-legal/CLAUDE.md`.